Get Compliance Settings on Claude Platform on AWS is called at the regional host `aws-external-anthropic.$AWS_REGION.api.aws`, and the request is signed with AWS SigV4. It returns the organization's Compliance Settings, which show whether the Compliance API is enabled. The curl call supplies AWS access keys through `--user`, a session token in `x-amz-security-token` and a workspace in `anthropic-workspace-id`:

```bash
curl https://aws-external-anthropic.$AWS_REGION.api.aws/v1/organizations/compliance_settings \
    -H 'anthropic-version: 2026-10-21' \
    --aws-sigv4 "aws:amz:$AWS_REGION:aws-external-anthropic" \
    --user "$AWS_ACCESS_KEY_ID:$AWS_SECRET_ACCESS_KEY" \
    -H "x-amz-security-token: $AWS_SESSION_TOKEN" \
    -H "anthropic-workspace-id: $ANTHROPIC_AWS_WORKSPACE_ID"
```